Amara is estimating what a finished Managed Agents (beta) run would have cost on another model. She multiplied all input tokens by one rate, which treats cached and uncached tokens alike and gives the wrong figure.

The Claude Cookbook orchestrator-pattern notebook prices each kind separately. Five-minute cache writes bill at 1.25x the model's input rate, 1-hour cache writes at 2x, and cache reads at that model's own cache-read rate. In Python, with `p` holding one model's dollar rates per million tokens and `u` a thread's `usage`:

```python
def reprice(u, p):
    cache = u.cache_creation  # None if no cache activity
    return (
        u.input_tokens * p["input"]
        + (cache.ephemeral_5m_input_tokens if cache else 0) * p["input"] * 1.25
        + (cache.ephemeral_1h_input_tokens if cache else 0) * p["input"] * 2.0
        + u.cache_read_input_tokens * p["cache_read"]
        + u.output_tokens * p["output"]
    ) / 1e6
```

This is for hypothetical prices. The real cost is already in `usage.list_cost`.